**Questions and answers on key events and content in GA4 Skills by Automations.app**

*How broad is the plugin?*
By its listing's count, GA4 Skills by Automations.app supplies 12 advanced workflows for Google Analytics 4 (GA4), spanning reporting, metrics, acquisition, key events, attribution and data quality.

*Where does it appear in the Claude marketplace, and what does its tier mean?*
It sits in the Data and Websites categories. The developer tier shown is Verified, which the marketplace gives to plugins from developers whose identity Anthropic has verified.

*Which skill looks at changes to key-event definitions?*
That is `ga4-event-definition-drift`. Besides altered key-event definitions, it diagnoses changes to registered custom dimensions, events that were renamed and events that are duplicated. Sanitized event-level aggregates and change evidence are its inputs.

*Which skill checks the rates built on key events?*
Rates belong to `ga4-key-event-rate-contract`. It reviews key-event rate calculations, denominators, repeat events, named key-event metrics and compatible funnel/conversion reporting, and it does so without overclaiming conversion rates. The two skills split the topic: one asks whether the definition of an event moved, and the other asks how a rate was computed.

*Is there a skill for page-level reports?*
Yes. `ga4-landing-view-grain` audits landing pages and page-path/content reports. The problems it looks for are mismatched scope, repeated views, mixed hosts and web/app stream scope. It also builds actionable content comparisons.